agri-mcp.tcit.cl, a Claude marketplace connector for the AGRI farm-management platform, runs AGRI's operational reports. Its listing names six: salary, product consumption, phytosanitary, cash flow, paddock performance and cost per kilo. Because Claude can run these reports through the connector, a user can put a question to it and receive an answer drawn from live data instead of an export.